URL mode is the mode of Model Context Protocol (MCP) elicitation in which the server gives the user a URL to open. Elicitation is how an MCP server requests information from a user during an interaction. With URL mode the interaction takes place out of band, and its data never passes through the client. That property suits it to sensitive flows, including credential entry and third-party OAuth authorization.